One agent configuration serves every studio on a freelance animation marketplace. All studios share rendering guidelines that the marketplace owns, while each studio's project notes change daily. Kept in a single pile, the two kinds of notes keep getting mixed.

Claude Managed Agents lets a session attach several memory stores (public beta), which are persistent collections of text files, up to a maximum of 8 per session. Multiple stores fit slices of memory with different owners or lifecycles: a read-only shared reference plus a read-write store per user, or one store per end-user, team or project under a single agent config. In Python:

```python
session = client.beta.sessions.create(
    agent=agent.id,
    environment_id=environment.id,
    resources=[
        {"type": "memory_store", "memory_store_id": guidelines.id, "access": "read_only"},
        {"type": "memory_store", "memory_store_id": studio_notes.id, "access": "read_write"},
    ],
)
```

A design that gives each of twelve topics its own store could not attach them all to one session.